Legacy `openURL` command handling is to be treated as a compatibility path only when Zoom Virtual Agent is embedded in an Android WebView. That rule is one of the hard guardrails in the `virtual-agent/android` skill of the partner-built Zoom plugin for Claude. The preferred approach, stated in the next guardrail, is DOM links or `window.open` handling plus explicit native routing.